**There's a `gcp_service_account_key` credential in our Bundle that isn't enabled in claude.ai. I'd like to fix its hosts through the Claude Tag API before anyone turns it on. Possible?**

Not through the API. A Bundle credential that Claude can't use because it isn't enabled in claude.ai counts as read-only in the Claude Tag API (beta, Claude Enterprise organizations only). The same goes for one that's still waiting for approval.

The type doesn't help here. `gcp_service_account_key` is one of the four types that the API can add, along with `bearer`, `basic` and `oauth2_jwt_bearer`, but the credential's state makes it read-only anyway. You can still fetch it and see `read_only` set to `true`, while an update to `allowed_hosts` returns `400` with `credential_read_only`. Make the host change in claude.ai.